**Q: I'm streaming a Claude response with strict tools, and one tool call's block never closed. The final stop reason was `schema_enforcement_failed`. Bug?**

That's expected behavior. Strict tools (`strict: true`) have their input held to a schema. When a response on a model later than Claude 5.5 stops with `schema_enforcement_failed`, the strict tool call that doesn't match is left out of the response, and so is every call after it. Calls that came earlier can stay. On a stream, the block for the mismatched call can remain open, so your handler shouldn't wait for it to close.

Don't run the earlier calls either: discard the whole response. On a message thread, a stream that has already sent part of a strict tool call ends with an `error` event.